Researchers reviewing two preclinical studies side by side may want to see who led each study, how long it ran, which animal model it used and its ID, along with what the studies had in common and where they diverged. Claude can deliver all of this in one Benchling-based study comparison. In an example covering ST042 and ST043, the output held per-study overviews, a table of key differences, an explanation of those differences, shared elements, key notebook entries and a conclusion.